**`refresh.resource` and `refresh.scope` on an `mcp_oauth` vault credential**

`resource` and `scope` are the optional fields of `refresh`, the token refresh configuration of an `mcp_oauth` credential (OAuth for a Model Context Protocol server) in the Claude API's beta endpoint `POST /v1/vaults/{vault_id}/credentials`. `resource` is the OAuth resource indicator, up to 2047 characters. `scope` is the OAuth scope for the refresh request, up to 8192 characters. Either may be null.

```json
{
  "refresh": {
    "client_id": "YOUR_CLIENT_ID",
    "refresh_token": "YOUR_REFRESH_TOKEN",
    "token_endpoint": "https://auth.example.com/token",
    "token_endpoint_auth": { "type": "none" },
    "resource": "https://mcp.example.com",
    "scope": "read"
  }
}
```